A special education teacher has a student who depends on written descriptions of pictures. A projected math question includes a drawing whose measurements matter, and she wants a description that lets the student attempt the problem without being handed the solution.

Anthropic's k12-check-for-understanding skill, which builds 1–3 item formative math checks, gives Claude two instructions for figures in a slide deck. First, a figure that has to be exact is drawn with a short Python script, using matplotlib or plain SVG. Second, the figure gets alt text, its written description, by the same rule the skill applies to a figure's `<desc>`: "enough to work the item, never the item's work done." Under that rule the description carries what the student needs to solve the item, and it stops short of doing the solving.